A summary of anomalies and action items is what a user gets after uploading a TRES Finance report export (an XLSX file) to Claude Code with the TRES Finance plugin installed. The report type is recognized from how the sheets are structured, and targeted checks are carried out by `scripts/analyze_report.py`. This analysis comes from the plugin's `tres-report-analyzer` skill.